**Annotated terminal log: from a committed file to a first message**

These notes follow one afternoon's work with the `ant` CLI on Claude Managed Agents. The repository already held a file, `./agents/summarizer.md`, describing an agent. Keeping agents, environments and other Claude Managed Agents resources as files under version control is what `ant apply` is for, and it had just been run.

**Note 1: finding the IDs.** After `ant apply`, the place to look is `claude-lock.json`. Under `resources`, every entry is named after its file, so the agent appears as `./agents/summarizer.md`, with an `id` beside it. The environment's ID comes from the same file.

**Note 2: opening a session.** Both resources must exist before this command is run:

```bash
ant beta:sessions create \
  --agent agent_011CYm1BLqPXpQRk5khsSXrs \
  --environment-id env_01595EKxaaTTGwwY3kyXdtbs \
  --title "Summarization task"
```

The JSON reply, shortened here, carried a third identifier:

```json
{
  "id": "session_01JZCh78XvmxJjiXVy3oSi7K",
  "status": "running"
}
```

**Note 3: carrying the session ID forward.** That `id` is the value for `--session-id` in the three event commands: `ant beta:sessions:events send`, `ant beta:sessions:events list` and `ant beta:sessions:events stream`. It comes from the create output, unlike the agent and environment IDs.

**Note 4: talking to the agent.** A user's words travel as an event of type `user.message`, whose `content` is a list of blocks. This one has a single text block:

```bash
ant beta:sessions:events send \
  --session-id session_01JZCh78XvmxJjiXVy3oSi7K \
  --event '{type: user.message, content: [{type: text, text: "Summarize the benefits of type safety in one sentence."}]}'
```